**Finding which Plugins an update could not add (Claude Tag API, beta)**

An update that tries to add a Plugin the organization has no access to is rejected by the beta Claude Tag organization API with status 400. To learn which identifiers caused the rejection, read the array `plugin_ids` in the error details: it lists every identifier in the request that matches no Plugin available to the organization, in the same order as sent. The details object is `BetaPluginNotAvailableErrorDetails`, and the error code is `plugin_not_available`.

```
error_code: "plugin_not_available"
plugin_ids: array of string
```